**How a build starts in riv2025-long-horizon-coding-agent-demo**

The riv2025-long-horizon-coding-agent-demo, an archived Anthropic repository, is driven by GitHub issues. A user creates an issue, and a team admin approves it by adding a rocket (🚀) reaction. From there the agent, which runs in an AWS container, clones the repo, writes all the code, commits it and deploys a live preview. The onboarding guide states the outcome directly: "No human writes a single line of the generated app."